Tools that agents call during a workflow run in Claude Managed Agents (beta) need one property above all: calling them twice must be safe. A workflow run executes a program that an agent wrote to run many other agents, each in a session thread. The run can create more than one thread for the same piece of work, and each of those threads can call your tool for it. Build the tool so that the second call does no harm.